A retired engineer who manages his own investments has two practical questions before connecting a financial data add-on to his AI assistant. Will he have to sign in again every time, and will his credential sit on someone else's machine? The listing for Finance Toolkit, a plugin in the Claude marketplace, answers both in one line: "Authenticate once via OAuth, no key is stored on the server." OAuth is a standard method for authorizing one application to connect to another. The key in question is the Financial Modeling Prep API key, which the plugin requires for access to 30+ years of financial data. Going by the listing's claim, he completes the OAuth step a single time, and the server does not keep his key.